**New to this: my SaaS provider handed me an Anthropic org ID for an EFS bucket. What do they need from me, and when?**

With Enterprise Frontier Safeguards (EFS) on Amazon S3, that provider takes the place of the Claude Console and Anthropic as your contact.

Before applying the Terraform file, send them your AWS account ID, the bucket name and the AWS region. Use that exact name for `bucket_name`, and pass your user profile ID, which they hold, as `user_profile_id` unless it's already written into your copy. After the apply, tell them it's done. They register the bucket and press "Test setup"; you don't.

A provider applying the file for one of its own customers passes that customer's `user_profile_id` the same way.